**Why did my chat script stop working after an admin login?**

*So, funny afternoon. I logged in with `ant auth login --scope "org:admin"`, exported the token, unset my API key, and tidied up some workspaces. Then I ran my usual script that prompts Claude from the same terminal, and it failed.*

That script is now authenticating with the admin token. An OAuth token whose only scope is `org:admin` can manage your organization through Anthropic's Admin API, but it doesn't work on the Messages API, which is where prompts to Claude go. Once the admin work is finished, run `unset ANTHROPIC_AUTH_TOKEN`, reactivate the `ant` profile you were using before the login, and restore the credential that your script normally uses. An Admin API key has the same limit and can't send messages either.